Gareth's firm has two portfolio systems connected after a merger, and one client also holds funds on a smaller private-investment platform. He asks what gets queried, and when. The alts-brief skill in Anthropic's Claude for Financial Advisors plugin sends five `source-extract` subagent reads every time: iCapital, Addepar, CAIS, Orion Connect and Envestnet. There is one exception. When the tool search finds tools for more than one liquid-book platform, their Step 2 (liquid book) reads wait on a question to the advisor about which is the book of record, while every other read still goes in the first message. If Gareth asks for the smaller alternatives platform, it gets its own `source-extract` dispatch in that same message, with Step 1's schema for the alternatives book, and the brief's Sources line names it.